Chat history in Claude for M365 is stored on the user's device, but what a user types, what they attach, and the parts of a document they ask Claude to handle do leave that device. An administrator tracing this content will find that it travels to whichever model endpoint the deployment was configured to use. For an organization on a third-party platform, that means an endpoint of its own on Vertex AI, Bedrock, or Azure, or its own gateway.